**Fields of `AgentMcpToolUse` in the Rust SDK**

`AgentMcpToolUse` is the Claude Managed Agents (beta) stream event for a call to a tool on an MCP server. Besides `name` and `input`, it carries `mcp_server_name`, which says which server the tool belongs to. Joining server and tool gives your own `approve` function a full label. That function asks a person or applies your rule, and it denies when nobody is watching.

```rust
// Event = BetaManagedAgentsStreamSessionEvents
// Permission = BetaManagedAgentsAgentEvaluatedPermission
Event::AgentMcpToolUse(call) if call.evaluated_permission == Some(Permission::Ask) => {
    let name = format!("{}/{}", call.mcp_server_name, call.name);
    let allowed = approve(&name, &call.input);
    // answer with user_tool_confirmation(&call.id, ...)
}
```